**`claude mcp add-json <name> -`**

In Claude Code, Anthropic's agentic coding tool, version 2.1.327 added a form of `claude mcp add-json` that ends in a single dash:

```bash
claude mcp add-json <name> -
```

The dash tells the command to read the MCP (Model Context Protocol) server's JSON from stdin, the standard input stream. Because the JSON arrives that way, any tokens it holds can stay off the command line. One limit applies: this form is not available inside a Claude Code session.